`/mnt/session/uploads/` and `/mnt/session/outputs/` are the two directories through which a Claude Managed Agents (beta) session trades files with the host application. The first holds input files that the developer uploaded through the Files API and attached as session resources; they are mounted read-only. The second receives files that the agent writes during the session, and the Files API captures them automatically so that they can be listed and downloaded afterwards. A self-hosted sandbox, where tools run in a container that the developer controls, has no `/mnt/session/outputs/` directory.